Students on a language-tutoring site see half of a grammar explanation frozen on screen. The turn never finished, and the developer holds no token that would resume it. A fresh answer would serve the student just as well as the rest of the old one.

The site uses Resumable Messages, a Claude Platform beta (header `resumption-2026-10-08`) in which a resumption token lets a later request carry on an unfinished turn. Starting again is one of its documented ways forward when no usable token exists, and it needs nothing from the failed attempt. The developer sends the request without a token and leaves out the blocks that the unfinished turn produced. The interface needs a matching step: the turn's output is removed from the display, so the student sees only the new explanation.